If a lead agent's `system` prompt starts workflow runs only to give each changed file to a reviewer, those runs need just one kind of agent. (A workflow run is how Claude Managed Agents, in beta, handles work with many pieces.) The same lead still spawns three kinds directly: reviewer, test writer and a copy of itself. The Python SDK expresses the split as two lists inside the lead's `multiagent_20261001` config, where `reviewer` and `test_writer` are existing agents:

```python
"subagents": {"type": "enabled", "predefined_agents": [reviewer.id, test_writer.id, {"type": "self"}],
              "inline_agents": {"type": "disabled"}},
"workflows": {"type": "enabled", "predefined_agents": [reviewer.id],
              "inline_agents": {"type": "disabled"}}
```

Each list is the `predefined_agents` field of its block.